Running many Zoom meeting bots raises two operational questions: how bots get their assignments, and how to tell whether an instance is still healthy. A message queue such as Redis or RabbitMQ is the recommended answer to the first, and heartbeat checks on the bot instances are the recommended answer to the second. Both recommendations appear in the meeting-bots guide of the partner-built Zoom plugin for Claude (anthropics/knowledge-work-plugins).